Checkpoint rejection in the signature step of Access Transparency log verification (beta, Compliance API) applies to a newly fetched checkpoint in three cases. First, a required key, one that must sign according to the Published key fingerprints table and the selection rules, is not in the verifier key set. Second, a required key has no signature line on the checkpoint, or its signature fails to verify. Third, no key is required at all, which happens for example when the verifier supports none of the algorithms.